A developer at a property management company is building a tenant helpdesk on Claude Managed Agents. Her first attempt tries to open a conversation directly, with nothing defined beforehand, and she cannot find a way to start one. The missing piece is the agent object: a persisted, versioned configuration holding the model, system prompt, tools, MCP servers and skills. Every Managed Agents flow begins with it, and no session (a stateful interaction with an agent) can start without one. She creates the agent once with `POST /v1/agents` and keeps the ID it gets. Whenever a tenant opens a chat, her app creates a session at `/v1/sessions` that references that ID along with an environment, the template for the container where tools execute. In the Python SDK's beta namespace:

```python
session = client.beta.sessions.create(
    agent=AGENT_ID,
    environment_id=ENVIRONMENT_ID,
)
```